**Will denying `Get*` and `List*` hide Safety Cases?**

*An automation role on Claude Platform on AWS has `AnthropicFullAccess`, plus a Deny on `aws-external-anthropic:Get*` and `List*`. That blocks all reads, flagged-message review included, correct?*

Incorrect. Those two wildcards never match the Safety Cases IAM actions, in a `Deny` statement or in an `Allow`. The Safety Cases API, for reviewing messages flagged by automated safety monitoring, uses actions whose names start with `Reveal` or `Respond`. Your role has them through `AnthropicFullAccess`, the only managed policy that includes them.

To remove the access, deny the actions by name with `Resource: "*"`:

```text
aws-external-anthropic:RevealAccountComplianceReviewCases
aws-external-anthropic:RevealAccountComplianceReviewNotices
aws-external-anthropic:RevealAccountComplianceReviewItem
aws-external-anthropic:RespondToAccountComplianceReviewCase
```